Residents report that an apartment building's maintenance bot sometimes can't file repair tickets. The server's output shows no trace of a failure. The bot is written in PHP and uses the Anthropic SDK's tool runner (beta), which catches a tool's exception and hands it to Claude as a result with `is_error: true`.

The silence is expected. Python is the only SDK that logs a failed tool: whenever a tool raises an unhandled exception, it records the full exception, stack trace included, through the standard `logging` module. The TypeScript, C#, Go, Java, PHP, and Ruby SDKs don't log the failure.

In those languages, logging belongs inside the tool function. Catch the exception there, write it to the application's log, and then either return a result or rethrow. The tool result won't serve as a substitute, because it holds the exception's message and not the full stack trace.